# Reference: the 16 tools of the Coralogix plugin for Claude

The Coralogix plugin for Claude lists 16 tools for working with Coralogix observability data. They fall into five groups when sorted by the subject in each name.

| Group | Count | Tools |
|---|---|---|
| Logs, traces and schemas | 3 | `get_logs_v1`, `get_traces_v1`, `get_schemas_v1` |
| Metrics | 3 | `metrics__list_v1`, `metrics__metric_details_v1`, `metrics__range_query_v1` |
| Incidents and alerts | 4 | `list_incidents_v1`, `get_incident_details_v1`, `get_alert_event_details_v1`, `manage_alerts` |
| Documentation and guidelines | 4 | `read_dataprime_intro_docs_v1`, `read_metrics_guidelines_v1`, `read_rum_log_intro_docs_v1`, `read_rum_sdk_docs_v1` |
| Other | 2 | `manage_parsing_rules`, `get_datetime` |

## Patterns in the names

Thirteen of the 16 names end in `_v1`. The three that lack the suffix are `get_datetime`, `manage_alerts` and `manage_parsing_rules`.

The three metrics tools start with `metrics__`, written with two underscores. One more tool has the word in its name, `read_metrics_guidelines_v1`, but it belongs with the tools for reading documentation and guidelines, each of which starts with `read_`.

Six names start with `get_`. Three of them cover logs, traces and schemas, two cover the details of incidents and alert events, and the sixth is `get_datetime`.

Two names start with `manage_`, one for alerts and one for parsing rules. Alerts therefore appear in two tools, `get_alert_event_details_v1` and `manage_alerts`, and incidents also appear in two, `list_incidents_v1` and `get_incident_details_v1`.